# Lecture notes: how the JSON request method decides where Claude Sonnet 5.5 reasons

Many Claude API requests ask Claude Sonnet 5.5 for JSON that can only be produced after a little working out: adding up a document's figures, applying a rule to a case, putting items in rank order. Claude Sonnet 5.5 often answers such requests without thinking first, especially when effort (the setting that controls how much it thinks) is `low` or `medium`. The consequence depends on how the JSON was requested.

**With structured outputs.** This feature makes the response text JSON that matches a schema you supply, so no extraction logic is needed, and it is the method to use wherever it's available. Because the text contains the JSON and nothing else, thinking is the one place left for the model to work the problem out. An answer given with thinking skipped can be less accurate.

**With JSON requested in the prompt.** This is the fallback when structured outputs can't be used. Claude Sonnet 5.5 often writes its working in the response text and puts the JSON at the end. That JSON usually holds the right answer, but a parser that treats the entire response as JSON fails on it.

**What `xhigh` effort costs under each method.** With adaptive thinking, the thinking type that lets the model think before it answers, raising effort from `high` to `xhigh` affects output tokens differently:

| Method | Output tokens at `xhigh` compared with `high` | Other effect |
|---|---|---|
| Structured outputs | More | Highest accuracy on these tasks |
| JSON requested in the prompt | About the same in total | JSON nearly always returned alone |

The second row stays level because the working was already being written at `high`. At `xhigh` it moves out of the response text and into the thinking.